**Reviewers on my team keep jumping between my long PR description and the code to figure out why I did things. Can Claude Code help present it better?**

Ask Claude Code for an artifact, a live web page it publishes to claude.ai on Pro, Max, Ultra, Team, and Enterprise plans. The page can render a diff or a design change with annotations beside the relevant lines, so reviewers read your reasoning next to the code and don't have to reconstruct it from a description. A prompt for this:

```text
Make an artifact that walks through this PR. Render the diff with margin annotations and color-code findings by severity.
```

The artifact stays private to you until you share it from the page header.